**A `TaskCreated` command hook that requires ticket numbers**

This `TaskCreated` command hook for Claude Code, written in bash, enforces a naming format. It reads the event JSON from stdin, pulls out `task_subject` with `jq`, and tests it against a regular expression. A subject that lacks a leading ticket number produces a stderr message and exit code 2, which blocks the task. Any other subject ends in exit code 0.

```bash
#!/bin/bash
INPUT=$(cat)
TASK_SUBJECT=$(echo "$INPUT" | jq -r '.task_subject')

if [[ ! "$TASK_SUBJECT" =~ ^\[TICKET-[0-9]+\] ]]; then
  echo "Task subject must start with a ticket number, e.g. '[TICKET-123] Add feature'" >&2
  exit 2
fi

exit 0
```